**Q: I wrote a class for my own HTTP transport, but I can't see where `AnthropicOkHttpClient` accepts it. What am I missing?**

A completely custom HTTP client bypasses `AnthropicOkHttpClient`, which belongs to the OkHttp-dependent artifact of the Anthropic Java SDK. The setup has three steps:

1. Swap your `anthropic-java` dependency for `anthropic-java-core`, which holds the core SDK logic and doesn't depend on OkHttp.
2. Make your class implement the `HttpClient` interface.
3. Use that class to construct `AnthropicClientImpl`, or `AnthropicClientAsyncImpl` for asynchronous calls.

In Gradle, the first step leaves you with this line:

```kotlin
implementation("com.anthropic:anthropic-java-core:3.27.0")
```

The core artifact exposes `AnthropicClient`, `AnthropicClientAsync` and their implementation classes, all of which can work with any HTTP client.